**Q: Will an uncaught exception inside a PHP tool blow up my whole agent script?**

No. The Claude PHP SDK's tool runner (beta) catches any exception thrown from a tool's `run` closure and forwards it to Claude as a tool result marked `is_error: true`. That happens automatically, and Claude can then respond to the failure.

The limitation shows up when you want a look at that error first. The PHP runner does not currently expose tool results before it appends them to the conversation, so there is no built-in moment to read or rewrite the error content. For that, switch to the manual `pushMessages()` pattern, the same one used in PHP for modifying tool results.